On the Claude API, Enterprise Frontier Safeguards (EFS) for customer traffic runs in beta through the Messages API. EFS stores eligible customers' safety data in a bucket that the serving company or the customer holds. The supported models, by family:

- Fable: Claude Fable 5.2, 5.1 and 5
- Opus: Claude Opus 5.6, 5.5, 5, 4.8, 4.7, 4.6 and 4.5
- Sonnet: Claude Sonnet 5.6, 5.5, 5 and 4.6
- Haiku: Claude Haiku 5.5 and 4.5